Keeping a command away from home directories while it works in its own project takes a broad deny followed by a narrow re-allow. Reads under `/Users`, or `/home` on Linux, are refused; `.` is then opened again for reading and writing. The command can still read system locations such as `/usr` and `/lib`. Anthropic Sandbox Runtime (srt) documents this pattern as workspace-only filesystem access.

```json
{
  "network": {
    "allowedDomains": [],
    "deniedDomains": []
  },
  "filesystem": {
    "denyRead": ["/Users"],
    "allowRead": ["."],
    "allowWrite": ["."],
    "denyWrite": []
  }
}
```